A fitness app builds workout plans as JSON with the Python SDK. Its reader takes the first text it finds, then unpacks the values in order as name, sets and reps. On Claude Sonnet 5.6, a plan sometimes fails to load, and once the reps showed up as the exercise name.

Structured outputs, which shape a reply to a JSON schema, call for three habits on Claude Sonnet 5.6. First, parse the last `text` block of the response, since an earlier one can contain unfinished JSON. Second, fetch each value by its key, because the fields might arrive in a different order from the schema's. Third, wrap `client.messages.parse()` in error handling. In both Python and TypeScript that method can raise a JSON error, and the app should catch it so that one bad plan doesn't crash the request.